When the OpenTelemetry collector that an admin entered in the Enterprise Admin Console relies on a private CA or expects a client certificate, Claude Code needs those certificates supplied through particular variables. It skips `OTEL_EXPORTER_OTLP_CERTIFICATE`, `OTEL_EXPORTER_OTLP_CLIENT_CERTIFICATE`, and `OTEL_EXPORTER_OTLP_CLIENT_KEY` for these exports, gRPC included. The private CA goes in `NODE_EXTRA_CA_CERTS`, while the client certificate and its key go in `CLAUDE_CODE_CLIENT_CERT` and `CLAUDE_CODE_CLIENT_KEY`.